To check how the latest span deliveries from the Claude API to an OpenTelemetry collector turned out, look at the telemetry destination registered for that collector. The `BetaTelemetryDestination` object, which the beta endpoint `POST /v1/organizations/telemetry_destinations` returns, carries the most recent results for span deliveries in the `traces` field nested under `delivery_health`.